**Q: When the law-student plugin compares several past exams, how does it tell a professor's real habits from one-offs?**

The cross-exam analysis in the claude-for-legal exam-forecast skill sorts patterns by how often they appeared. Stable patterns showed up in most or all past exams: subject weights, question style, and professor hobby horses, meaning favorite topics. One of the skill's examples of a hobby horse is "always tests third-party beneficiaries even when it's a minor topic in class". Variable patterns appeared in some exams but not all: policy essays, open-book versus closed-book differences, and take-home versus in-class differences. Its example for policy essays is "appeared in 2 of 4 past exams — usually when the semester covered a policy-heavy topic late".